Testing email on self-hosted Claude Managed Agents requires the right path to the `cma-server` binary. Kubernetes uses `/usr/local/bin/cma-server`:

```bash
kubectl -n cma-server exec deployment/cma-server -- /usr/local/bin/cma-server check-mail \
  -config /etc/cma-server/config.yaml -to user@example.com
```

Docker Compose uses a path under `/opt/cma-server/bin/` that includes the architecture: `linux_amd64`, or `linux_arm64` when the host is Arm. The Arm version looks like this:

```bash
docker compose exec cma-server /opt/cma-server/bin/linux_arm64/cma-server check-mail \
  -config /etc/cma-server/config.yaml -to user@example.com
```

Both forms end in the same `check-mail` command, which sends a test email to the `-to` address.